**Q: How does crm-autopilot figure out which person in Salesforce an email belongs to, and what happens when it isn't clear?**

The search key is the `Email` field. The `crm-autopilot` skill in Anthropic's small-business plugin looks contacts up by address, and Salesforce email matching is case-insensitive, so capitalization differences do not block a match.

When the result is ambiguous, the skill shows the business owner three values to help resolve it: `FirstName`, `LastName` and `Account.Name`, the name of the contact's company. Once the person is identified, the contact's `Id` becomes the `WhoId` on any activity logged against them. `WhoId` is the activity field that points to the person involved.